Mei leads a site reliability team whose engineers used to question every first-pass diagnosis that Claude posted. She suspects they now act on them without checking, but she has only a feeling.

Anthropic's On-Call Kit gives her a number for it. The kit's `handoff` skill, which tells Claude how to write the weekly note for the incoming on-call, requires a rubber-stamp fraction in the "On-call health" part of every handoff. It is the share of diagnoses acted on with no recorded verification step.

The skill treats this fraction as "the early warning that humans stopped cross-examining" and points to `eval/replay.md` for more. In the kit, Claude investigates and a human decides what to do. Because the measure counts recorded verification steps, Mei can read it weekly next to the incident, page and false-page counts.